A participant in the freeform breakout of Anthropic's Agent SDK workshop (anthropics/agent-sdk-workshop) who turns on a tool category needs somewhere to put the data that feeds it. The place for those JSON files is `02-breakouts/freeform/data`. Finding nothing inside that folder at the start is expected, because it is intentionally left empty until the participant drops in files for the enabled categories, for example `calendar.json` for the `schedule` category.